# Error handling in the Anthropic C# SDK, versions 13.5.0 to 13.15.0

Typed error information arrived in version 13.5.0 (2026-11-04). That release introduced exception classes for HTTP statuses and for API error codes, together with error details types and new error type values. `AnthropicServiceException` gained five properties, and `AnthropicApiException` gained two:

```csharp
static string Describe(AnthropicServiceException e) =>
    $"{e.Type} {e.ErrorCode} {e.ApiMessage} {e.Details} {e.Body}";

static string Locate(AnthropicApiException e) =>
    $"{e.RequestID} {e.WorkspaceID}";
```

Outside error handling, 13.5.0 added an `ids` filter for listing workspaces.

Later releases extended the vocabulary of errors, often beside a new capability.

Version 13.6.0 (2026-11-05) brought an error code for ramp limit errors and codes for External Key validation failures; it also added support for signing organization members out everywhere.

The `sandbox_egress_restricted` error reached the Admin API in two steps: write methods got it in 13.7.0 (2026-11-09), and plugin methods got it in 13.11.0 (2026-11-19), the release that also added Claude Code managed settings to the Admin API.

Billing was a theme of 13.10.0 (2026-11-17). It added `contract_spend_limit_reached` on messages, `user_profile_billing_not_authorized`, and error codes for linked billing refusals. It also shipped beta support for the `billing_policy` request parameter and webhook events for external key failure and recovery.

Version 13.12.0 (2026-11-20) contributed a single code, `image_dimensions_too_large`. Ten days later, 13.15.0 (2026-11-30) added `api_key_requester_unconfirmed` to the Admin API, `user_profile_cleared` to workspace updates, and error codes for cost report size limits.